**Troubleshooting: an MCP client mishandles missing resources**

*Applies to Model Context Protocol (MCP) specification version 2026-07-28, for `resources/read` requests, which ask a server for the contents of a resource identified by its URI.*

**Symptom 1: the client treats a deleted resource as an empty one.**

The likely cause is a server that answers with an empty `contents` array when it finds nothing at the URI. Servers MUST NOT do this for a non-existent resource. The client cannot tell from an empty array whether the resource exists and has no content or was never there. Change the server so that it returns a JSON-RPC error with code `-32602` (Invalid Params), which is what it MUST send when the requested resource does not exist:

```json
{
  "jsonrpc": "2.0",
  "id": 5,
  "error": {
    "code": -32602,
    "message": "Resource not found",
    "data": {
      "uri": "file:///nonexistent.txt"
    }
  }
}
```

In this response, `error.data.uri` holds the URI that could not be found.

**Symptom 2: the client reports an unknown error with code `-32002`.**

Earlier MCP protocol versions used `-32002` for "resource not found", and a client that recognizes only `-32602` will miss its meaning. For backwards compatibility, clients SHOULD accept `-32002` as a not-found error as well, so route both codes to the same handling.

**Symptom 3: a server written for 2026-07-28 sends `-32002`.**

The allowance for the older code is addressed to clients, who should tolerate it on receipt. A server on version 2026-07-28 is held to `-32602` for a missing resource, so update the code that it emits.